Tomasz, a freelance mobile developer, follows his coding session from another screen while a helper agent works through a test suite. He sees only a status for the helper and wants to watch each step it takes.

In Claude Code these helpers are subagents, workers inside the session, and the other screen is a Remote Control client. Version 2.1.251 added live streaming of a foreground subagent's tool calls and results to Remote Control clients. The condition is the word "foreground". Background subagents, which are the default, still show status only.

A status-only view therefore fits a subagent running in the background. For Tomasz to see the tool calls and their results as they happen, the subagent has to be a foreground one, on Claude Code 2.1.251 or later.